To analyze a swap curve with the LSEG plugin for Claude, a user must name a currency such as EUR, USD, GBP, CHF or JPY. A reference rate index such as ESTR, SOFR, SONIA or TONA may be added but can be left out, and when no valuation date is given, today's date is used. These are the inputs that the `/analyze-swap-curve` command gathers, and its argument hint reads `<currency e.g. EUR> [index e.g. ESTR]`. An invocation that follows the hint looks like this:

```
/analyze-swap-curve EUR ESTR
```